**The `/command_name` syntax**

`/command_name` is the syntax for executing commands in the Model Context Protocol (MCP) chatbot project of the Claude Academy course "Claude with Amazon Bedrock". The user types a forward slash followed by the name of the command in the chatbot's command-line interface. It is distinct from `@doc_name`, which the same chatbot uses for mentioning a document.

```
/command_name
```